**Client-side prune: an alternative that needs a gate**

A client-side prune means the application itself removes content from a Claude conversation at natural boundaries. It is an alternative to server-side context editing or compaction for long loops with bulky results. Two costs come with it. The prompt cache breaks from the point of the edit onward. On models that run the preserved-thinking check, editing earlier turns also invalidates the thinking that comes later in the conversation. For that second reason, the prune has to be gated on models that run the check.